**Which platforms follow Anthropic's published Claude retirement dates?**

*We call Claude through Microsoft Foundry. Aren't Anthropic's deprecation dates only for its direct API?*

No, they cover more than that. The dates on Anthropic's model deprecations page apply to all Anthropic-operated platforms: the Claude API, Claude Platform on AWS, Claude Models on Google Cloud (Anthropic managed), and Microsoft Foundry.

One of these platforms can still have its own date for a given model, and in that case the page lists the date alongside the platform's name. Claude Opus 4.5 is an example. Its retirement date is January 22, 2027, but on Microsoft Foundry it retires on February 22, 2027, for Azure subscriptions that sent requests to it before January 22, 2027. Other subscriptions follow the January date.